Two brothers run a small bicycle shop, and each uses Claude Code on a Max plan to maintain the shop's booking site. Tomás pinned his default mode months ago and wants it left alone. Rafael once picked a different starting mode for himself without pinning it. Both heard that the default was changing and wondered whether their choices would be touched.

According to Anthropic's Claude changelog, new Claude Code sessions on Pro, Max, and Team plans run in auto mode starting August 14, but existing choices are treated in two ways. For someone who has pinned a default, as Tomás did, nothing changes. Someone who chose a different default themselves, as Rafael did, may see a one-time prompt asking whether they would like to switch. The prompt is a question, so Rafael can answer it either way, and the word "may" means that he might not see it at all.